Make is a plugin listed in the Claude marketplace on claude.com. Its listing carries the tagline "Build Make automations and AI Agents from Claude", which sums up what the plugin is offered for. A user installs it by pressing the "Add to Claude" button on the listing page, and that link opens in a new tab.